`low` effort is the portable way to get quicker, cheaper responses from Claude. It works on models that let thinking be turned off, such as Claude Haiku 5.5, and on models that always think, such as Claude Sonnet 5.6. Turning thinking off with `thinking.type` on the Messages API doesn't travel the same way: code written with that setting fails when it is pointed at a model that always thinks.